**Q: I've been building on the Claude API for a while and always understood that a Claude subscription gives you nothing on the API side. A colleague on our Team plan says otherwise. Who's right?**

Your colleague is right. Both the Claude Max plan and the Claude Team plan include monthly credits for the Claude API. The credits have to be claimed, and the way to claim them is to link a Claude Console organization to your plan. The Claude Console is where your account for API access lives. Your understanding does reflect something true, since a Claude account and a Console account operate independently, even under one email address. Linking the Console organization is the step that gets you the Max or Team credits.